**Designer here. I figured all the Managed Agents demo chats present tool use identically, so one look is enough. True?**

No, each of the three chat quickstarts for Claude Managed Agents (beta) handles it differently. The research analyst on Vercel's Chat SDK displays a live feed of tool calls while the reply streams in. The spreadsheet analyst on assistant-ui converts the session's event log into messages and tool cards. The personal finance assistant on CopilotKit has custom tools that render interactive charts inline in the conversation. You can run them from `anthropics/claude-quickstarts`, under `managed-agents/chat-sdk`, `managed-agents/assistant-ui` and `managed-agents/copilot-kit-ag-ui`.